**Survival rate of intent.md files**

Survival rate is the lagging indicator for capturing intent in Anthropic's AI-native SDLC playbook. It is the share of `intent.md` proto-specs that the product owner accepts into Stage 2: Design rather than closes. An acceptance is recorded as the merge of the artifact, and a rejection as the closed review. Teams additionally count the changes to `intent.md` made after the first `spec.md` commit for the same change.